**My plan was to start a Managed Agents session and then attach a memory store midway with `resources.add()`. Any problem with that?**

Yes, that plan won't work. In Claude Managed Agents, memory stores can be attached only when the session is created, and `resources.add()` can't add them later. Put the memory store in the optional `resources` array of the session creation request.

That array accepts three kinds of resource: files, GitHub repos and memory stores. They're attached at startup to the container, the isolated compute instance where the agent's tools execute. Decide before creating the session whether the agent will need a memory store, because a session created without one can't gain it through `resources.add()`.